**After migrating to my company's Claude Enterprise org, I assume my old personal account sticks around so I can grab leftovers whenever I want. Right?**

That's not how it works. Once the move into a Team or Enterprise organization finishes, your personal Claude account closes, and you can't open it or export from it. If you subscribed through the Apple App Store, the closure comes a few weeks later. Everything left behind is deleted along with the account under Anthropic's data retention practices. That includes Claude Docs, other artifacts that didn't move, custom skills, and Cowork tasks in the cloud. Save whatever you want to keep before you click "Move now."